**Who checks that a prompt and directory are safe to run**

When Claude Code runs in GitHub Actions through the base action, responsibility for trusting the prompt and the working directory belongs to the caller, meaning the workflow that invokes the action. No trust boundary is enforced by the action itself, because all it does is install Claude Code and execute it with whatever inputs it receives. This thin-wrapper design is the trust model of the Claude Code Base Action, `anthropics/claude-code-base-action`.